**`limit` on List Telemetry Destinations**

`limit` is an optional query parameter of `GET /v1/organizations/telemetry_destinations`, the beta Claude API endpoint that lists an organization's telemetry destinations. It controls how many destinations come back on one page of results. The value is a number in int32 format and must fall between 1 and 1,000. When a request omits `limit`, each page holds up to 20 destinations, because 20 is the default.